An install count of 319,381 appeared on the Claude marketplace page for a plugin that lets Claude Code users manage repositories, issues, pull requests and workflows without leaving their development environment. The plugin with that figure was GitHub, the Claude Code plugin that works through the official GitHub MCP server.